The term "study intervention" in the NIH/FDA protocol template of Anthropic's Clinical Trial Protocol skill extends to products that already have a marketing authorization. Section 6 of the template names three situations in which this holds: when the product is used or assembled (formulated or packaged) in a way different from the approved form, when it is used for an unapproved indication, and when it is used to gain further information about an approved use.